**SAP MDK MCP Server: a short briefing**

The SAP MDK MCP Server is a plugin in the Claude marketplace. Its subject is the SAP Mobile Development Kit, abbreviated MDK, and its purpose is AI-assisted development of applications built with that kit.

**Scope.** The marketplace listing describes the plugin's range with four verbs. A developer uses it to create, validate, migrate, and deploy cross-platform mobile apps. These are the listing's own claims about the plugin.

**Tools.** Four tools come with the plugin, and every name begins with the prefix `mdk-`:

- `mdk-create`
- `mdk-gen`
- `mdk-manage`
- `mdk-docs`

**Two lists of four.** The count of activities and the count of tools happen to match, but the wording does not. Only "create" appears in both lists, as the activity and as part of the name `mdk-create`. The remaining tool names end in `gen`, `manage`, and `docs`, while the remaining activities are validation, migration, and deployment. The listing gives the tools by name alone and does not say which tool handles which activity.

**Access.** The listing page carries an "Add to Claude" link, which opens in a new tab.